`allowedMcpServers` with a `serverCommand` entry tells Claude Code to allow a stdio MCP server by the command that starts it. The entry is an array of the command and its arguments, and it is matched exactly. This `settings.json` example allows only the stdio server that the listed `npx` command starts:

```json
{
  "allowedMcpServers": [
    { "serverCommand": ["npx", "-y", "@modelcontextprotocol/server-filesystem"] }
  ]
}
```